Claude Sonnet 5 is a model in Anthropic's Sonnet line, and its model ID is `claude-sonnet-5`. Anthropic's changelog on claude.com announced it as "the most agentic Sonnet model yet." That description is Anthropic's own, and it compares Claude Sonnet 5 with the Sonnet models released before it, such as Claude Sonnet 4.6.

```
claude-sonnet-5
```